To get a plugin read while its GitHub repository is private, line up three things. Install the Claude GitHub App on the repository and have it connected to your Claude organization. Make sure the GitHub account you connected has push access to that repository. Then consent to the upload of the repository's source to Anthropic. With any one of these missing, the private repository won't be read by the developer portal for Anthropic's directory.